**`x-should-retry` and `retry-after` side by side (Anthropic Java SDK)**

`x-should-retry` and `retry-after` are the two response headers that shape retries of Claude API requests in the Anthropic Java SDK.

| Header | What it decides |
|---|---|
| `x-should-retry` | Whether to retry. The value `true` or `false` takes precedence over the status code. |
| `retry-after` | How long to wait between attempts. |

If `retry-after` is absent, the SDK falls back to a short exponential backoff, a wait that grows from one attempt to the next.